**Azure cloud** is the Config page field that tells the Microsoft 365 connector for Claude Desktop in Claude for Government which Microsoft cloud the tenant uses. Microsoft 365 GCC, the standard Government Community Cloud, relies on the commercial Microsoft Entra service, so its app is registered at `entra.microsoft.com` and the field remains **Commercial**. GCC High and DoD tenants are in the Azure Government cloud: they register at `https://entra.microsoft.us` or `https://portal.azure.us` and pick the matching value.